**My mental model is binary: an Agent Skill is either in Claude's context or it isn't. Correct?**

Not quite. An Agent Skill loads in three stages, a design called progressive disclosure, so it is often only partly in context:

1. **At startup:** the metadata, meaning `name` and `description`, at about 100 tokens per Skill.
2. **When the Skill is triggered:** the `SKILL.md` body, under 5k tokens.
3. **As needed:** bundled resources, which cost nothing until accessed. Reference files load when read, and scripts contribute only their output.

Consider a custom `pdf-processing` Skill and a request to extract and summarize a PDF's text. Claude reads `SKILL.md`, sees that form filling isn't needed, and leaves `FORMS.md` unread. Only relevant content occupies the context window at any given time.